**I'm trying to change the inference geography on our Claude Models on Google Cloud workspace and the field won't budge from `global`. Am I missing a permission?**

Your permissions aren't the issue. On Claude Models on Google Cloud (Anthropic managed), every workspace uses `global` as its default inference geography, and the setting is read-only. If you want to select the region where inference happens for Claude Desktop on third-party (3P), the mode that routes inference through your chosen provider, configure Google Cloud's Agent Platform instead. On Agent Platform, Claude Desktop sends inference requests directly from the user's machine to the regional endpoint you configure.